The reply from an undocumented endpoint can be received in four forms with the Anthropic Go SDK: as a library-defined model, an object that `encoding/json` can deserialize, an `*http.Response`, or a `[]byte`. Outgoing data has four forms as well: one of the library's "...Params" structs, an object that `encoding/json` can serialize, a `[]byte`, or an `io.Reader`. These fill the `result` and `params` positions, respectively, of `client.Post(ctx, path, params, &result)`, where `result` is passed by address.